**An hour is too long for one call in our system. Can I make the Claude API give up after 10 minutes?**

Not after 10, because the lowest accepted value is 15. The setting is the server timeout, which is how long the API works on one request, and its default is 60 minutes. Shortening it is part of the Resumable Messages beta. Send the beta header `resumption-2026-10-08` and add `server_timeout_minutes` at the top level of the request body, as in this excerpt:

```json
{
  "server_timeout_minutes": 15
}
```

The value must be an integer from 15 to 60, so fractions of a minute are out. Since the maximum equals the default, the field can only shorten the timeout and can't extend it past 60 minutes.